Priya's chat app could read documents through a protected Model Context Protocol (MCP) server until a user tried to save one. The server refused and named only `files:write`. Her code requested a new token with exactly that permission, and now reading is broken.

The server behaved correctly. In the MCP authorization specification (version 2026-07-28, HTTP-based transports), the `scope` parameter of an insufficient-scope challenge SHOULD list the scopes, or permissions, needed for the current operation. A server is not required to repeat scopes the client was granted before.

Accumulating scopes across operations is the client's responsibility, through the Step-Up Authorization Flow, in which a client requests a new access token with an increased set of scopes. Priya's app should compute the union of the scopes it previously requested and the scopes in the current challenge, then re-authorize with that combined set. Doing so preserves the earlier read permission.